**`meta` in the QuickDesign CLI**

The `meta` command group of the QuickDesign CLI handles deployment to Meta and analytics. `accounts`, `pages` and `pixels` show the connected ad accounts, Facebook pages and pixels. `campaigns [--account]` and `adsets` list campaigns and ad sets. `insights`, `report` and `radar` provide performance analytics, and `radar` takes `--compute` for fresh grades. `settings` displays the stored Meta account settings.

```
quickdesign meta campaigns [--account]
quickdesign meta radar --compute
```